A meditation app raises the reply length limit so `claude-haiku-5-5` can write one long guided session. The developer expects the setting to fall back afterward, yet it stays raised for the rest of the chat.

That is how the SDK helper for message threads behaves. Message threads are a beta feature (header `message-threads-2026-08-12`) that keeps a conversation on the server. An update makes no API call, and it applies to every later turn. A one-turn change takes a second update to restore the old value.

- Python, TypeScript, Ruby: `thread.update(...)`
- C#: `thread.Update(p => p with { ... })`
- Java: `thread.update(b -> ...)`
- PHP: `$thread->update([...])`
- Go: direct assignment, such as `thread.Params.MaxTokens = ...`

Updates have a limit. After the thread's first response, `system`, `tools`, and fixed fields (those that must match the value stored with the thread) can't change this way. Changing them takes a new thread.